**Where Slack messages go when Claude reads or writes them**

Any Slack message that Claude reads or writes in Claude Desktop on third-party (3P) ends up at the inference provider, because it joins the conversation. If that provider is one such as Microsoft Foundry or the Claude API, conversation content reaches Anthropic-operated infrastructure. The link between the device and Slack is a separate matter, and Anthropic is not in that path. Choosing the organization's own Slack app instead of Anthropic's Slack app changes neither of these two points.